VS Code, Vim, Emacs, and other major editors use the rust-analyzer engine, the official Rust language server. A developer working on Rust in Claude Code can have that same engine behind the code intelligence there too. The plugin that makes use of it, as its Claude plugin marketplace listing states, is Rust Analyzer LSP.